**Our repo's `.claude/settings.json` lists a plugin marketplace. It appears when I open Claude Code normally, but `claude -p` on a fresh machine acts as if it doesn't exist. Why the difference?**

Folder trust explains it. A marketplace declared under `extraKnownMarketplaces` in a repository's `.claude/settings.json` applies only in a trusted folder, and the two session types get there differently.

In an interactive session, Claude Code registers the marketplace once the contributor accepts the workspace trust dialog for that folder, and not before.

A non-interactive `-p` run depends on trust that already exists. The entries apply only if the user accepted trust for that folder interactively earlier, or if you set the folder's `hasTrustDialogAccepted` flag in `~/.claude.json`. On your fresh machine neither has happened, so Claude Code ignores the entries without a message.